A freelance developer is building an obscure-parts finder for a vintage-motorcycle restorer. Each search leads to different forums and small shops, which makes a fixed list of websites impossible to write ahead of time.

Claude Managed Agents environments have two networking modes. Under `limited`, the `web_search` and `web_fetch` tools reach only hosts in `allowed_hosts`, which suits jobs whose sites are known. The other mode, `unrestricted`, is for cases like this one, where the sites can't be listed in advance.

Its reach is broad: `unrestricted` grants full egress, meaning outbound network access, to the whole sandbox and not merely to the two web tools. Someone setting this up on another person's behalf should offer the mode with that warning and leave the decision to them. If the restorer accepts, secrets and sensitive files stay out of the sandbox.